**Do allow and block entries in Claude Tag fill in omitted fields the same way?**

*I assumed both kinds share defaults, so I'm generating them from one template that sets only `hosts`.*

They differ on ports and methods. When you add a domain entry through the Claude Tag API (beta, Claude Enterprise organizations only), each `match` field that you leave out gets a default based on the entry's action.

An allow entry starts narrow: `ports` becomes `443`, and `methods` becomes `GET`, `HEAD` and `OPTIONS`. A block entry starts wide, covering every port and every method. The two agree only on `path_patterns`, which defaults to every path.

With your template, a hosts-only block entry matches any request to those hosts, while a hosts-only allow entry matches just those three methods on port 443.